**`task_budget` spend does not track payload size**

`task_budget` spend and request payload size are separate quantities in a Claude API agentic loop. The payload keeps growing because the client resends the conversation, while the advisory budget (beta header `task-budgets-2026-03-13`) decrements only for generated tokens and unseen content. Anthropic's three-request example has payloads of about 20, about 7,800 and about 13,000 input tokens, roughly 20,820 altogether. The budget over the same requests went down by 19,000 of its 100,000 tokens.